**Do all Claude models think without being asked?**

*I assumed every Claude model reasons automatically, but the model I'm calling never returns a thinking block, even on hard prompts. My request has no thinking settings at all.*

The default depends on the model. Claude 5 and later models think by default, but on some models thinking stays off until the request sets the `thinking` parameter. If you call one of those models and leave `thinking` out, its responses contain no thinking block.

Look up which thinking types your model supports and whether it thinks by default. If it is one where thinking starts off, add `thinking` to your Claude API request.